**Meeting registrant endpoints in the Zoom Meetings API**

The `registrants` resource of a Zoom meeting is covered by the Invitation & Registration tag in the Zoom plugin's Meetings inventory (anthropics/knowledge-work-plugins). The collection path lists and adds registrants, a separate path performs batch registration, and the path ending in `{registrantId}` fetches or removes one registrant.

```
GET    /meetings/{meetingId}/registrants                 meetingRegistrants
POST   /meetings/{meetingId}/registrants                 meetingRegistrantCreate
POST   /meetings/{meetingId}/batch_registrants           addBatchRegistrants
GET    /meetings/{meetingId}/registrants/{registrantId}  meetingRegistrantGet
DELETE /meetings/{meetingId}/registrants/{registrantId}  meetingregistrantdelete
```

Note that the delete operation ID, `meetingregistrantdelete`, is written entirely in lowercase.